**SignNow on the Claude marketplace: eSignature work through conversation**

SignNow is a plugin listed on the Claude marketplace under the line "Automate eSignature workflows directly from Claude". An eSignature workflow is the sequence of steps around getting a document signed electronically, from preparing the document and asking for signatures to checking on the request and collecting the signed copy.

The component that does the connecting is the SignNow MCP server. It links Claude directly to a user's own SignNow account, and through that link the whole eSignature workflow can be managed in conversation.

A user works by saying in plain language what is needed. The listing names four kinds of work that Claude can then carry out:

1. Sending signature requests.
2. Creating documents from templates and pre-filling them.
3. Tracking the status of invites.
4. Retrieving signed files.

Three kinds of document work are given as uses for the plugin: contracts, agreements and approvals. The benefit is the listing's own claim. It says that users "get documents signed faster without switching between tools", and its reasoning is that Claude handles the SignNow actions, which leaves the user to concentrate on their work instead of chasing signatures.